A product manager named Hannah has a table with sixty columns and wants all of them but one long text field that clutters her export. She would rather not type fifty-nine names.

Whether she can skip the typing depends on her warehouse. The SQL dialect reference of the data-context-extractor skill, found in the data plugin of Anthropic's knowledge-work-plugins repository, gives these forms of column exclusion:

```sql
-- BigQuery
SELECT * EXCEPT(column_to_exclude)
-- Databricks SQL
SELECT * EXCEPT (column_to_exclude)
-- Snowflake
SELECT * EXCLUDE (column_to_exclude)
```

BigQuery and Databricks SQL share the keyword `EXCEPT`, while Snowflake's keyword is `EXCLUDE`. If Hannah's data is in PostgreSQL, Redshift or MySQL, the shortcut is unavailable: the reference says those dialects have no EXCEPT for column selection, so she must list the columns she wants explicitly.